**Q: Do I need to inspect `stopReason` on a terminated session too, or only on idle? Writing the exit logic for a Claude Managed Agents stream in PHP.**

Only on idle. The loop over a session's event stream has two exit checks, and they differ:

```php
foreach ($stream as $event) {
    // ...handle the event...
    if ($event->type === 'session.status_idle' && $event->stopReason->type !== 'requires_action') {
        break;
    }
    if ($event->type === 'session.status_terminated') {
        break;
    }
}
$stream->close();
```

The idle check needs the stop reason because `requires_action` means the session is waiting on you, for example to confirm a tool call, and streaming must continue. For `session.status_terminated` the event type alone is enough. After either `break`, close the stream that the PHP SDK's `$client->beta->sessions->events->streamStream()` returned.